`next_page` carries the pagination cursor in a Claude Code Usage Report response from the beta Claude API endpoint `GET /v1/organizations/usage_report/claude_code`. When `has_more` is `true`, it holds an opaque token such as `"page_MjAyNS0wNS0xNFQwMDowMDowMFo="`; when no more pages are available, it is null. Send the token as the `page` query parameter to get the following records.

```bash
curl -G https://api.anthropic.com/v1/organizations/usage_report/claude_code \
    -H 'anthropic-version: 2026-10-21' \
    -H "Authorization: Bearer $ANTHROPIC_API_KEY" \
    -d 'starting_at=2026-07-01' \
    -d 'page=page_MjAyNS0wNS0xNFQwMDowMDowMFo='
```